For a single pledge-drive weekend, a community radio station wants its playlist-notes assistant to write fundraising copy. The developer's habit is to edit the shared configuration on Friday and try to remember to undo it on Monday. Claude Managed Agents avoids the edit: when creating a session (one running instance of an agent), the `agent` field can take the `agent_with_overrides` form. Five settings can be overridden: `model`, `system`, `tools`, `mcp_servers` and `skills`. In TypeScript:

```ts
const session = await client.beta.sessions.create({
  agent: {
    type: "agent_with_overrides",
    id: agent.id,
    system: "You write pledge-drive announcements for a radio station.",
  },
  environment_id: environmentId,
});
```

The `version` key is optional in this form and is left out here. The overrides affect only the session being created, so the station's other sessions run the agent unchanged.